# How to block an MCP tool call by parameter value in Claude Code

Claude Code can refuse a call to an MCP server's tool when one of the call's parameters holds a particular value. Parameter rules for MCP tools in settings files need Claude Code v2.1.352 or later.

**1. Collect the real names.** The rule needs the tool name, the parameter name and the value that Claude sends. Run `claude -p` in your shell with `stream-json` output, using a prompt that calls for the tool. This prompt requests a subagent on Opus, which Claude starts with the Agent tool:

```bash
claude -p "Use a subagent on Opus to list the test files" --output-format stream-json --verbose
```

Look through the output for the `tool_use` block whose `name` is the tool of interest (`Agent` for this prompt). The parameter names and values are in that block's `input`. For your MCP tool, swap in a prompt that calls for it.

**2. Write the deny rule.** The form is `mcp__<server>__<tool>(param:value)`. With a server that you named `github`, these settings stop `create_pull_request` whenever `repo` starts with `acme-private`:

```json
{
  "permissions": {
    "deny": ["mcp__github__create_pull_request(repo:acme-private*)"]
  }
}
```

**3. Confirm that the rule loaded.** Each rule has to name exactly one tool and a parameter. While loading a settings file, Claude Code skips a whole-server rule such as `mcp__github(repo:x)`, a tool-pattern rule such as `mcp__github__*(repo:x)`, and an MCP allow rule with parentheses. Skipped rules show up in `claude doctor` output and in the invalid-settings dialog at the start of an interactive session.